`end_turn` is the only `stop_reason.type` that lets a client finish on an idle when it follows dynamic workflow runs in Claude Managed Agents (beta), and it is not enough alone. The `session.status_idle` event must also arrive while the client's set of open run IDs is empty. In Python, where `open_runs` holds runs seen in `workflow_run.created` and not yet in `workflow_run.status_ended`:

```python
for event in stream:
    match event.type:
        case "session.status_idle":
            if not open_runs and event.stop_reason.type == "end_turn":
                break
```

With a run still open, such as a paused one, an `end_turn` idle leaves the loop running.